If a `managedMcpServers` entry in Claude Desktop on 3P stops loading after automatic MCP server sign-in is switched on, a missing companion key can be the cause. Three things must be present: a `clientId`; a `scope`, containing `openid` except when `authFlow` is `broker`; and a sign-in location given as `tenantId`, a single `authorizationServer`, or the pair `authorizationUrl` and `tokenUrl`. These are the requirements of `oauth.autoConnect`, and the app does not load the entry without them.